The data preparation reference in the scvi-tools skill, part of Anthropic's Bio-Research plugin in the GitHub repository anthropics/knowledge-work-plugins, explains how to prepare AnnData objects for scvi-tools models. It calls proper preparation critical and lists three key requirements. The data must hold raw counts that have not been normalized, highly variable genes must be selected, and the object must be registered with a proper `setup_anndata()` call.